Retrieval needs two sets of vectors, one for the corpus and one for the search query, and the Claude Cookbooks Voyage AI example labels them differently. With a client created as `vo = voyageai.Client()`, the list of documents is embedded by `vo.embed(documents, model="voyage-2", input_type="document").embeddings`. The query string is wrapped in a list and its single vector is taken with `vo.embed([query], model="voyage-2", input_type="query").embeddings[0]`. Both calls use `voyage-2`; what separates corpus from query is the `input_type` value.